**Glossary of error-handling terms for the Claude API SDKs**

**Typed exception.** A class that an Anthropic SDK raises when a Claude API request fails. Every HTTP status code maps to a specific class in each SDK, and application code should always test for that class.

**String matching.** The practice of searching an error's message text for a phrase in order to work out what went wrong. It is the wrong way to detect Claude API failures, since the typed class already identifies the status.

**Retryable error.** A 429 rate limit, a status of 500 or higher, or a network failure. A 429 caused by a monthly spend cap is the exception and is not retryable.

**Non-retryable error.** Any other 4xx response, such as 400, 401, 403 or 404. Each category that the program treats differently from the rest gets a `catch`, `except` or `rescue` clause of its own.

**Catch-all.** One broad clause that receives every failure. Used alone, it throws away the per-status information that the SDK classes were defined to carry.

**Base class.** A general class at the top of an SDK's exceptions. Python and Ruby have two, `APIError` and `APIStatusError`, and PHP has the matching pair `APIException` and `APIStatusException`. TypeScript lists `APIError`, Java lists `AnthropicServiceException`, and C# lists `AnthropicApiException`.

**Fallback clause.** The clause for remaining HTTP errors, written after the not-found and rate-limit clauses. It names `APIStatusError` in Python and Ruby, `APIStatusException` in PHP, `AnthropicServiceException` in Java and `AnthropicApiException` in C#. TypeScript uses `APIError`, and that check comes after the one for `APIConnectionError`.